**Handoff memo: what infrastructure must provide for the browser container**

To the team that owns the cluster: our agent drives a browser through the browser toolset, which is in beta in Anthropic's Python and TypeScript SDKs. The SDK doesn't configure the network or create the download directory, so the items below fall to the deployment and to our driver, the code that operates the browser.

*Address ranges.* Deny link-local and private ranges, for IPv6 as well as IPv4. The cloud metadata address `169.254.169.254` falls within what must be denied.

*Destinations.* Open outbound connections to the hosts the task needs and to no others. We will send the list of hostnames. If your rules are written against IP addresses, resolve those names at container start.

*DNS.* The container's resolver is the only permitted DNS destination.

*Loopback.* A Kubernetes NetworkPolicy or a cloud firewall acts outside the browser's container, so it has no view of loopback traffic inside. If those are the only rules, a web page can connect to whatever listens on loopback. A DevTools port is the example to keep in mind, because it reveals the list of open tabs together with the address that controls each tab. Please tell us what listens there.

*Download directory.* Create `/task/downloads` explicitly, give it mode `0700`, and mount it `noexec,nosuid,nodev`.

*Our side.* When a download fails, the driver reports a `download_failed` state change. We will fill its `error` field with a fixed phrase and won't copy exception text into it, because that text can include the file path or the URL.